**`src/anthropic/_cloud_clients/`**

`src/anthropic/_cloud_clients/` is the directory where the code generator writes the platform clients of the Anthropic Python SDK. Their tests are generated into `tests/cloud_clients/`. Modules with the same names exist in `lib/`, but they only re-export the clients. The SDK's CLAUDE.md contributor guide says that a new platform client gets a package of its own, containing `_client.py` and an `__init__.py` that exports only the client classes.